**What can be configured for Claude in a Slack channel through the API?**

Six things can be configured: whether Claude is on, the standing guidance it reads, the default model, where sessions run, what Claude does while a Slack guest is in the channel, and how it takes part. In the Claude Tag API (beta, Claude Enterprise only), these map in order to `enabled`, `instructions`, `model`, `environment_id`, `guest_policy` and `reply_mode`. Code that builds a request may skip any of them. Code that parses a response can count on finding every one of the six.